**Q: One of the required fields Tres returned for my exchange has a URL as its mapping. I'm guessing that isn't something I fill in?**

You guessed correctly. The TRES `exchangeRequiredFields` query lists an exchange's credential fields, and each field has a `mapping`, normally a key such as `platform_keys.api_key`. When the `mapping` starts with `https://`, the field is an integration guide link rather than a credential input. The `tres-wallets-upload` skill in the TRES Finance plugin for Claude Code tells Claude to skip such a field as an input and to show it as a clickable link instead. The rule appears in step EX-2, where the fields are fetched and only the remaining ones are stored, and again in step EX-3, where credentials are collected.